**Five mistaken beliefs about Claude tool use, corrected**

The tool runner mentioned below is the SDK helper that runs tools when Claude calls them and manages the conversation.

*"Switching to Claude Opus 5.6 takes the tool runner out of beta."* It does not. Beta status applies on `claude-opus-5-6` just as on `claude-haiku-4-5-20251001` or any other model, and on each supported platform and API.

*"Amazon Bedrock and Claude Platform on AWS support the same things."* For the tool runner they differ. Amazon Bedrock and Amazon Bedrock (bedrock-runtime) each list a single API, the Messages API, in beta for all models. Claude Platform on AWS lists Managed Agents as well as the Messages API.

*"The Anthropic managed offering on Google Cloud adds Managed Agents support."* The word "managed" in the name signals no such thing for the tool runner. Claude Models on Google Cloud lists only the Messages API, in beta, in both the Anthropic managed and the Google managed form. Microsoft Foundry has that same single entry.

*"There is no feature for making tool inputs follow a schema."* Strict tool use exists for this need. It enforces JSON Schema compliance on the tool inputs that Claude produces.

*"Parallel tool calls are outside the developer's control."* Parallel tool use is a Claude Platform feature that a developer can act on in three ways: turning parallel calls on, formatting them, and turning them off.